A two-person studio wants an agent that tidies up level files for their puzzle game. Their first plan was to write a shell runner themselves and wire it to the model.

Claude Managed Agents (beta, header `anthropic-beta: managed-agents-2026-04-01`) already offers a built-in set of tools, called the agent toolset. An agent receives it through one entry in the `tools` array of `POST https://api.anthropic.com/v1/agents`, and that entry's `type` is `agent_toolset_20260401`. Among the tools that can be configured within it are `bash`, `web_fetch` and `web_search`.

```json
"tools": [
  {
    "type": "agent_toolset_20260401",
    "default_config": { "enabled": true, "permission_policy": { "type": "auto" } },
    "configs": [
      { "name": "web_fetch", "enabled": false },
      { "name": "web_search", "enabled": false }
    ]
  }
]
```

Here the studio keeps `bash` on through the default and switches off the two web tools, since tidying level files does not need the web.